**On-call conversation: an `ant` CLI session stops authenticating**

Priya was running the `ant` CLI against the Claude API with Workload Identity Federation (WIF), which exchanges her Okta service app's JWT for a short-lived Anthropic access token. She asked Marco for help when the exchange began to fail.

**Priya:** All I get is a `401` `authentication_error` saying `Authentication failed`. It gives no cause.

**Marco:** That response is opaque, so rereading it won't help. The deny reason is recorded in the Claude Console, on the authentication history page at `https://platform.claude.com/keys/workload-identity?tab=history`. Did this setup ever work?

**Priya:** It worked this morning. How would I have recognized success for certain?

**Marco:** A good exchange returns an `access_token` starting with `sk-ant-oat01-` and an `expires_in` value in seconds. If it had never succeeded, my first suspect would be `issuer_url`, since a mismatch there is the Okta-side cause seen most often. The URL has to contain `/oauth2/<auth-server-id>`, and the Okta org authorization server can't be used.

**Priya:** Ours ends in `/oauth2/default`, and nobody has changed it.

**Marco:** The built-in default server counts as a custom authorization server, so that form is valid. When did you last write the token file?

**Priya:** I wrote it once, when I opened the shell.

**Marco:** The CLI rereads the file that `ANTHROPIC_IDENTITY_TOKEN_FILE` points to on each exchange, so it has been picking up this morning's Okta token all day. A long-running shell needs a timer that requests a new token from Okta and refreshes the file. Check the history page first to confirm what was actually denied, and add the timer either way.